**Was Claude Fable 5.2 handicapped by truncated search queries?**

A colleague says Anthropic's DeepResearch Bench II harness chopped its searches, which would explain the gap to Opus.

**Answer:** The cutting happened, but Anthropic found no sign that it lowered scores. The harness cut any query over 120 characters at the last whole word and told the agent. That hit 57% to 59% of pre-release Claude Fable 5.2's searches, 49% of Claude Sonnet 5.5's, and 26% to 31% in the other settings. Within a task, Fable 5.2's runs with more cuts did not score lower. Follow-up runs on November 6 and 7, 2026, compared cutting with refusing long queries. On 43 tasks, Fable 5.2 at `high` effort trailed Claude Opus 5.5 by 0.9 points with cutting and 1.9 with refusal, which was not a measurable change.